**Q: For the Epilepsy Foundation's AWS Imagine grant, the benefit of Claude was just saving time, wasn't it?**

Time was only part of it, according to David-Alexandre Jost, the Chief Technology and Innovations Officer who wrote the submission in a day with Claude. "The value was not only speed," he told Anthropic. The day went into shaping a strong story about Sage, the Foundation's AI epilepsy assistant, instead of staring at a blank page. Jost added that the experience held a lot of lessons, and that he was taking them back to the Foundation's core and development teams so more people there could work the same way.